Showing users which pages a streamed search found means catching the event that follows the pause in a Claude Messages API stream. Before the pause, a `server_tool_use` block named `web_search` has opened, and `content_block_delta` has delivered the query as `partial_json` inside an `input_json_delta`. Afterward, this event arrives:

```sse
event: content_block_start
data: {"type": "content_block_start", "index": 2, "content_block": {"type": "web_search_tool_result", "tool_use_id": "srvtoolu_xyz789", "content": [{"type": "web_search_result", "title": "Quantum Computing Breakthroughs in 2025", "url": "https://example.com"}]}}
```

Its `tool_use_id` equals the `id` of the earlier `server_tool_use` block, and the cited response streams after it. The block to look for is `web_search_tool_result`, the output of the web search tool.